# Runbook review: closing steps for an MCP tunnel deployment

A teammate submitted these final steps for a Claude Enterprise MCP tunnel, deployed with Docker Compose as another install of a tunnel that already exists. The tunnel carries requests from claude.ai connectors to the team's MCP servers through the stack's proxy, `mcp-proxy`.

> 1. Make one test tool call through the connector.
> 2. Look at any install's proxy log sometime that day.
> 3. Accept any `request completed` line.
> 4. Remove the tunnel to clean up after the test.

**Steps 1 and 2: wrong log, and one call may be too few.** This runbook adds an install to an existing tunnel, so the evidence has to come from the new install's own `mcp-proxy` log. Rewrite the steps as a loop that repeats the call until that log shows `request completed` with status `200` or `202`.

**Step 2: the timing is too loose.** Give the exact command, and say that it runs within 2 minutes of each call:

```bash
docker compose logs --since 2m mcp-proxy | grep "request completed"
```

**Step 3: any line isn't enough.** Match `request_host` against the connector's hostname to pick the right line. Then read `status`, which is the MCP server's response, and confirm that the `200` or `202` was logged at the time of the request.

**Step 4: delete this step.** Removal is for a tunnel that is no longer needed. This one was in use before the new install and stays in use afterward, so a passing test ends the runbook with the tunnel left in place.